**Safety checks, links, and the home app for custom Claude for Android widgets**

Safety checks let Claude examine what a custom Claude for Android widget sends out, including between the user's taps, and they count toward usage limits. For links, the Claude app usually shows the address and asks before opening, although a link to a site the user allowed can open right away. The home screen app displays the widget, so it can read what the widget shows and press its buttons. Custom widgets are in beta on the Pro, Max, and Ultra plans.